An operations lead at a trading firm has some rules tied to particular wallets and a clearing rule tied to swaps and bridges. He wants to check how each kind of condition is sent to Tres Finance. In the TRES Finance plugin, the tres-erp-rule-suggestions skill converts rules from its `rules.json` file to the `upsertRule` input, which applies them via MCP, and it treats the two conditions differently.

`conditions.wallets` becomes `filters.wallets`, enriched with `id`, `address` and `parentPlatform` looked up from `erp.wallets`. `conditions.tags` becomes `filters.tags`, formatted as `[{"id": "TAG", "name": "TAG"}]`, so the tag text fills both fields.

His clearing condition in `rules.json`:

```json
"tags": ["SWAP", "BRIDGE", "INTERNAL TRANSFER"]
```

is sent in `filters` as:

```json
"tags": [
  {"id": "SWAP", "name": "SWAP"},
  {"id": "BRIDGE", "name": "BRIDGE"},
  {"id": "INTERNAL TRANSFER", "name": "INTERNAL TRANSFER"}
]
```